**Q: What does stage 3 of the attack-surface-analysis skill in the Claude Security plugin actually do?**

Stage 3 is the Configuration Interaction Audit. In the Claude Security plugin for Claude Code, this stage of the attack-surface-analysis pipeline examines the target program's runtime configuration options, meaning those set in a config file or on the command line, and looks for dangerous combinations of them. It covers combinations that implicitly disable or bypass a security-relevant feature, and logically inconsistent combinations that the program accepts without error. The stage is not a bug hunt. Individual vulnerabilities that turn up while the configuration is being analyzed are treated as a byproduct, not as the goal.